**`join_failure_reason` in `meeting_assistant_updated`**

`join_failure_reason` is an optional field on the `meeting_assistant_updated` activity from the Claude API's Compliance endpoint `GET /v1/compliance/activities`. It says why the Claude Meetings assistant did not join a meeting and is set only when `action` is `join_failed`. Its seven values are `assistant_error`, `audio_check_failed`, `not_admitted`, `stopped_before_join`, `unspecified`, `verification_challenge` and `wrong_account`.

```json
{
  "type": "meeting_assistant_updated",
  "action": "join_failed",
  "join_failure_reason": "not_admitted"
}
```